**Q: We run Claude Desktop against Google Cloud and want to try managing it from the web console. What are the first steps?**

Begin by asking your Anthropic representative, and then sign in at claude.ai/admin-settings. The order matters: the Enterprise Admin Console, the optional web console for Claude Desktop on third-party clouds, is available once Anthropic sets up an organization for your deployment. The same two steps apply to deployments on Amazon Bedrock or Microsoft Foundry. Anthropic announced the console on September 8, 2026, as a beta. In it you set the inference method, MCP servers, plugins, users, and role-based access.